**Sometimes we put document text straight into a Claude API request, and sometimes we upload through the Files API. Same host, so does Access Transparency treat them alike?**

No. Access Transparency, which logs human views of your content by Anthropic personnel as `anthropic_access` events, covers three things on the Claude API: prompts, completions, and data embedded directly in the API inputs. Document text placed in the request falls in the third group. The Files API is not covered, and neither is the Message Batches API, even though both are served from `api.anthropic.com`. This matches zero data retention (ZDR), which leaves out the same two APIs. If your developers run Claude Code with an API key, that traffic is covered as Claude API traffic.